A community food bank in Brooklyn wants its pantry inventory reviewed on Fridays at 8 PM, before Saturday's volunteers arrive. The volunteer developer has `agent` and `environment` objects in Python and would rather not host a timer.

A scheduled deployment in Claude Managed Agents (beta) lets the agent start those sessions itself. With the Python SDK, one call creates it:

```python
deployment = client.beta.deployments.create(
    name="Weekly pantry review",
    agent=agent.id,
    environment_id=environment.id,
    initial_events=[
        {
            "type": "user.message",
            "content": [{"type": "text", "text": "Run the weekly pantry review."}],
        },
    ],
    schedule={
        "type": "cron",
        "expression": "0 20 * * 5",
        "timezone": "America/New_York",
    },
)
```

`agent` and `environment_id` supply the required agent and environment configuration. The `user.message` in `initial_events` starts each session's work. The `schedule` pairs the cron expression for Friday at 20:00 with the New York timezone.